Organization API endpoints were first supported by the Anthropic CLI (`ant`) in version 1.27.0 (2026-08-26), and version 1.37.0 (2026-09-30) recorded them as generally available. Version 1.37.0 also widened the Admin API. It added Claude Enterprise analytics, spend limits, RBAC (role-based access control) groups and roles, per-user usage and cost reports, and Plugins and Plugin Marketplaces. It further allowed a plugin's org-wide installation setting to be removed.